**Runbook: `invalid_client` from `auth.claude.com`**

*Applies to:* apps on Claude Platform OAuth (beta) that authenticate with a client assertion, a short-lived JWT, instead of a client secret.

*Where it can appear.* The pushed authorization request (PAR) endpoint, the token endpoint and the revocation endpoint all use JWT client authentication (RFC 7523), so any of the three can return this error. It comes back as JSON with `error` and `error_description`. Error responses are governed by OAuth 2.0 (RFC 6749), as are the token endpoint and the authorization code flow.

1. **Check the history.** For PAR and token calls, the app's **Client authentication history** in the Claude Console says which check failed. Revocation calls aren't recorded there.
2. **Confirm the signer.** The assertion must come from your identity provider, the service in your own infrastructure that signs short-lived JWTs for your back end and publishes public keys as a JSON Web Key Set (JWKS). Anthropic is never the identity provider.
3. **Confirm the registration.** Anthropic accepts JWTs signed with your keys when your organization has registered the identity provider through Workload Identity Federation in the Claude Console. `auth.claude.com` checks the assertion against the keys registered for its issuer and against your app's settings.
4. **Separate the two uses of `iss`.** Inside the assertion, the `iss` claim is your identity provider's issuer. The `iss` query parameter on every redirect to your app is something else: it comes from RFC 9207, authorization server issuer identification. Don't copy one into the other.
5. **Inspect `aud` and `client_id`.** `aud` is the app's configured audience, not the client ID or the full endpoint URL. `client_id` is still required in the body, and an unknown one causes this error.